**Error: `is not available for organizations with restricted compliance settings`**

The error text `is not available for organizations with restricted compliance settings` means that your organization's compliance settings don't allow Claude Code's self-hosted Agent Proxy. Examples of such settings are HIPAA being enabled, customer-managed encryption keys (CMEK), and FERPA settings. The next step is to contact your Anthropic account team.